To tell whether a QuickBooks transaction has a receipt attached, the month-end-prep skill in Anthropic's small-business plugin looks for a value above 0 in `AttachmentCount`. Other questions about a register row map to fields in the same way, according to the skill's QuickBooks reference. The vendor or customer involved is named in `EntityRef.name`, the general ledger (GL) account category is given by `AccountRef.name`, and any free-text description of the transaction is kept in `Memo`.